The slow-command reminder for Claude Opus 5.6 asks the model to make slow commands finish sooner, and its effect depends on where it is placed. Sent as a system message after a slow command, it cut average time by about 15 percent in Anthropic's testing, with similar quality and slightly higher cost. Putting the same text in the system prompt helps less, about 8 percent.